A real estate search assistant on `claude-sonnet-5-6` uses thinking `display: "summarized"`. Its developer wrote a heuristic that guesses which `thinking` blocks are user-friendly status notes and which are reasoning, and the guesses are often wrong.

The heuristic has no marker to rely on. Progress updates, the short notes Claude writes before tool calls, do have text under `"summarized"`, but nothing distinguishes them from reasoning blocks. Switching to `display: "titles"` changes what comes back: a progress update block then has at most one thinking title.

For a clean separation, the assistant should use `display: "updates"` with the `thinking-display-updates-2026-08-18` beta. Under that setting, each `thinking` block with text is a progress update, so the heuristic can be deleted. Progress updates are in beta on Claude Platform.